**Pairing session: caching a tutoring app's prompt on Claude Sonnet 5.5**

Priya's tutoring app called the Claude Messages API with automatic caching, a top-level `cache_control` field that places a cache breakpoint on the last cacheable block. She asked Tom why anyone would add more.

"Your system prompt hardly ever changes, and the conversation changes every turn," Tom said. "Explicit breakpoints are for sections that change at different frequencies, or for times when you want to decide exactly what gets cached. You put `cache_control` on the content block itself."

"Do I lose the automatic one?"

"No, the two combine, except on Amazon Bedrock (`bedrock-runtime`), where the top-level field returns a 400 error. Make `system` an array and mark its text block." He typed:

```json
{
  "model": "claude-sonnet-5-5",
  "max_tokens": 1024,
  "cache_control": { "type": "ephemeral" },
  "system": [
    {
      "type": "text",
      "text": "You tutor students in algebra.",
      "cache_control": { "type": "ephemeral" }
    }
  ],
  "messages": [{ "role": "user", "content": "How do I factor a quadratic?" }]
}
```

Priya proposed marking four different blocks. Tom told her that a request has 4 breakpoint slots and that the automatic breakpoint occupies one of them. With four explicit markers in place, the top-level field has no slot and the API returns a 400 error.

Her last question concerned cost, because she also graded homework through the Batch API. Tom explained that writes are billed at 1.25 times the base input price for a 5-minute lifetime and 2 times for a 1-hour lifetime, and that caching multipliers stack with the Batch API discount, long context pricing and data residency. He added a caution for any later switch to a model priced by prompt length: cache reads and cache writes both count toward that length.